Autocomplete offers nothing when the developer of a real-estate listing writer looks for a request option that the Claude API accepts. The params builder in the installed crate has no setter with that name, and the developer is considering forking the crate to add one.

No fork is needed. The Anthropic Rust SDK (in beta) can send a parameter that it has no type for through `extra_field()`, which takes the parameter's name and its value. Call it on the params after building them:

```rust
let params = MessageCreateParams::builder()
    .model(Model::ClaudeOpus5_6)
    .max_tokens(1024)
    .messages([MessageParam::user("Describe a two-bedroom loft")])
    .build();
let params = params.extra_field("new_parameter", true);
let message = client.messages().create(params).await?;
```

Here `new_parameter` and `true` stand in for the real name and value. The other settings stay typed as before.